**When Zoom Virtual Agent knowledge lives somewhere else**

The GitHub repository anthropics/knowledge-work-plugins contains a partner-built Zoom plugin, a Claude plugin for planning, building and debugging Zoom integrations. Among its use cases is one titled "Virtual Agent Knowledge Base Sync Pipeline". It addresses the situation in which knowledge content is kept outside Zoom but has to remain synchronized so that Zoom Virtual Agent responses reflect it.

Three conditions point to this use case. The first is that the authoritative knowledge base, the source of truth, sits in a different content management system (CMS). The second is that web sync on its own does not suit the way the content is structured. The third is a need for ingestion and updates that run as repeatable automation.

To carry out the work, the use case names a skill chain, meaning an ordered list of the plugin's skills to draw on. The chain has three links: virtual-agent comes first, zoom-rest-api second and zoom-oauth third.

The pipeline itself opens with two setup steps. A team starts by settling on a sync mode, weighing sitemap, link-discovery or manually entered URLs against a custom API connector. Having made that choice, it configures an S2S OAuth app together with the scopes that the sync requires.